**An agent needs a dataset, and the sandbox is self-hosted**

Consider an agent in Claude Managed Agents (beta) that must analyze a dataset kept in S3, with the session running in a self-hosted sandbox. Anthropic won't mount that dataset, since it doesn't mount files or GitHub repositories into such sandboxes. What the developer can do is write down where the data lives, so that the code launching the sandbox can fetch it. An S3 path works for the dataset, and a commit SHA works for source code. Either reference goes in the session's `metadata` field, which C# and Go call `Metadata`.